**Why a mistyped workspace ID finds no telemetry destinations**

Suppose an organization has a telemetry destination with `workspaces.type` set to `all`, and a script filters the destination list by a single mistyped workspace ID. That destination is not matched, and neither is any other, because the ID does not identify one of the organization's workspaces. An ID from outside the organization behaves the same way. The Claude API applies this rule to the `workspace_ids[]` query parameter of its beta List Telemetry Destinations endpoint, `GET /v1/organizations/telemetry_destinations`.